**Checking an app by interacting with it**

An agent can check a mobile app by using it: launching an Android emulator or iOS simulator, tapping, entering text, scrolling and capturing screenshots. Five tools whose names begin with `automation_` are listed for this work, namely `automation_tap`, `automation_type`, `automation_scroll`, `automation_take_screenshot` and `automation_find_view`. They belong to the Expo connector on the Claude marketplace, which calls this capability its Devices feature.